**Decision guide: choices a shopper makes in Subtotal: For Shoppers**

Subtotal: For Shoppers is a Claude marketplace plugin for asking about your own retail purchases and managing which brands receive them. Using it involves a few decisions.

**Which sign-in should I use?** There are two. One is signing in to Subtotal with your email. The other is signing in with a retail account, and that route comes with two limits: access is read-only, and it covers that one store alone.

**What kind of question do I have?** Questions go to Claude in plain English. If the concern is spending, ask what you spent at a retailer last month. If it is a type of product, ask for your purchases in a category. If it is a single order, ask which items were in it.

**Do I want to stop a brand or remove an account?** The plugin offers both. Stopping a brand means that the brand no longer receives that account's purchases. Disconnecting applies to the account itself. In either case, the plugin's listing says Claude asks for your confirmation first.

**Which tools does the plugin include?** It has six. Two names begin with "disconnect": `disconnect_account` and `disconnect_brand_access`. Two begin with "list": `list_accounts` and `list_retailers`. The remaining two are `get_purchases` and `link_retailer_account`.